**`remoteControlAtStartup` when Claude Desktop has no saved choice**

`remoteControlAtStartup` is the Claude Code setting that Claude Desktop uses, until you save a choice, to decide whether new sessions connect to Remote Control (access from your other devices). If the Remote Control dropdown or switch shows **Off** or **Only start new sessions** and you never changed either control, nothing is saved. Set the key to `false` in `~/.claude/settings.json`:

```json
{
  "remoteControlAtStartup": false
}
```

This also stops terminal sessions from connecting automatically. Where managed settings set the key to `true`, set `disableRemoteControl` to `true` in the same file instead.